A company selling contract-analysis software wants to run Claude's most capable models, but its platform lead would rather keep whatever record the traffic leaves in the company's own cloud storage, examined by the company's own staff. Enterprise Frontier Safeguards (EFS), which is in beta, is built for this arrangement. EFS is Zero Data Retention (ZDR) for eligible organizations that use Claude's most capable models, meaning Anthropic doesn't retain the prompts and responses. What gets written, called Sealed Safety Data, goes to storage that the customer owns.

EFS has two parts, and it includes both: customer-owned storage, and review of Safety Cases by people at the customer's organization. The contract-analysis team therefore plans for a storage location that it owns and for employees who will review Safety Cases.